A repeat customer writes to Aaliyah to say that her hair oil's Amazon page is there but can't be purchased. Aaliyah has no idea what is blocking it, and she needs a cause she can act on.

This is the question handled by `listing-buyability`, a skill in the Amazon Selling Partner plugin. The plugin, offered in beta on the Claude marketplace, connects an Amazon Seller Central account to Claude. Per its listing, the skill diagnoses why a seller's listing isn't buyable, then relays the specific reason together with the next step.

It reaches the diagnosis by checking the three things that make a listing buyable. Two of these are a complete product and a valid purchasable offer. For Aaliyah, the result is a named reason why shoppers can't buy the hair oil, along with what to do next about it.